**Handing Claude an outcome to work toward**

Some jobs take several steps: files have to be read, information has to come in through a connector, and a document has to be produced at the end. When you want to state the result and let Claude work through those steps, the feature to use is Claude Cowork. Each such piece of work runs as a Cowork session, and both claude.ai and Claude Desktop can start one.